Luis, a wedding photographer, has his month-end spreadsheet but still wants the printable one-page version, and he isn't sure whether producing it requires running code.

It does not have to. The close packet format of the month-end-prep skill in Anthropic's small-business plugin gives several routes to the PDF summary, the one-page file that accompanies the xlsx workbook. When a script is being run, the format says to use the `xlsxwriter` or `reportlab` Python library. The alternative is to instruct Claude to render the content and export it through the Desktop connector's print-to-PDF capability. There is also a manual fallback: if a script isn't available, the user can print the PDF from the workbook's P&L (profit and loss) sheet. Luis already has the workbook, so he can open that sheet and print it to PDF himself.